**Checking whether a Claude model can skip up-front thinking**

A developer who wants to turn off up-front thinking on the Claude API sends `thinking: {type: "between_tools"}`. Whether a particular model accepts that value can be looked up before the request is sent. Call the Models API with `GET /v1/models/{model_id}` for one model, or `GET /v1/models` for the list, and read the thinking capabilities in the response. Since October 15, 2026, the answer is reported in this field:

```
capabilities.thinking.types.between_tools
```